Hana maintains a large repository in which several teams have each written their own guidance file for Claude. She doesn't know how many of these files exist, and she suspects they vary a lot. She wants all of them found and judged by the same standard.

The `claude-md-improver` skill, part of the CLAUDE.md Management plugin in the Claude marketplace, covers both needs. It scans a repository for all CLAUDE.md files, the files that hold project memory for Claude, so Hana doesn't have to locate each one by hand. It then evaluates them against quality criteria. The plugin's listing names four: commands, architecture, gotchas and conciseness. To start the scan, Hana says "audit my CLAUDE.md files", which is one of the phrases that trigger the skill.